# How to Run Claude Code Evals in GitHub Actions

An eval is a prompt plus the checks that define an acceptable result. These steps set up continuous evals for Claude Code, following the example in Claude Academy's AI-native SDLC playbook.

**1. Confirm the prerequisites.** You need a CLAUDE.md and a feedback loop (Stage 4: Test in the playbook). For infrastructure, you need CI that can run Claude Code non-interactively and an API key with budget for eval runs.

**2. Define the triggers.** CLAUDE.md, skills, and hooks steer the agent, so they deserve the regression testing that code gets. In `.github/workflows/agent-evals.yml`, run the suite on changes to those files and on a nightly schedule:

```yaml
name: Agent evals
on:
  pull_request:
    paths: ['CLAUDE.md', '.claude/**', 'evals/**']
  schedule:
    - cron: '0 2 * * *'
```

**3. Prepare the job.** Set `fetch-depth: 0` on the checkout, since each eval starts from an older commit. Then install Claude Code and supply the key from a secret:

```yaml
    steps:
      - uses: actions/checkout@v4
        with:
          fetch-depth: 0
      - run: npm install -g @anthropic-ai/claude-code
      - name: Run eval suite
        env:
          ANTHROPIC_API_KEY: ${{ secrets.ANTHROPIC_API_KEY }}
```

**4. Run and grade each eval.** In the shell loop, `$eval` is the path of one eval's JSON file and `/tmp/run` is the scratch checkout made for it. Claude Code receives the eval's prompt non-interactively, and the suite's grading script `check.sh` evaluates the run:

```bash
( cd /tmp/run
  claude -p "$(jq -r '.prompt' $eval)" \
    --allowedTools "Read,Edit,Bash(make test)" \
    --output-format json > /tmp/result.json
  /tmp/evals/check.sh "$eval" /tmp/result.json ) || failed=$((failed + 1))
```

The `failed` counter rises by one for every eval that does not pass.